Priya maintains a deploy script that shortens how long her build pipeline's Anthropic tokens last. After each change she inspects the rule by hand, because she isn't sure what success looks like.

The Claude API's Update Federation Rule endpoint answers that in the same call. A federation rule binds an external OIDC identity to Anthropic, and a successful update returns HTTP 200 with the rule as a JSON `FederationRule` object.

```bash
curl https://api.anthropic.com/v1/organizations/federation_rules/$FEDERATION_RULE_ID \
    -H 'Content-Type: application/json' \
    -H 'anthropic-version: 2026-10-21' \
    -H "Authorization: Bearer $ANTHROPIC_API_KEY" \
    -d '{"token_lifetime_seconds": 3600}'
```

Her script can test for status 200 and then read the body. The bearer value must be an OAuth access token with the `org:admin` scope, from `ant auth login --scope org:admin` or a workload identity federation rule; Admin API keys are not accepted. Updating an archived rule returns 400 instead.